`/fork` is the Claude Code command that copies the current conversation into a new background session (a full conversation that runs with no terminal attached) while the original continues. It refuses one category of session: any session started with launch flags the copy wouldn't inherit, such as a replaced system prompt or a `--tools` allowlist. In that case Claude Code says the session can't be forked and makes no partial copy. Sessions dispatched from agent view, the research-preview screen opened with `claude agents`, fork normally, and the copy gets the original's agent definition and appended instructions.